**Interface spec: what appears on screen while the agent works**

*Product.* A parcel-tracking assistant built with the Python SDK on the Messages API and Claude Opus 5.6. Its next lookup depends on what the last one returned, so interleaved thinking (reasoning between tool calls) affects it, and reasoning can turn up partway through the tool loop.

*Customer view.* Customers get a status line between calls and see no reasoning. Progress updates are the Claude Platform feature for this, and the view does not render interleaved thinking.

*Engineer view.* The internal console shows how the model reads each result. Its calls to `client.messages.create` pass:

```python
thinking={"type": "adaptive", "display": "summarized"}
```

The console reads the thinking blocks in every response of the loop. When a request delivers a tool result, the response can begin with thinking about that result.

*Console rendering.* Each block of `response.content` is routed by type:

```python
for block in response.content:
    match block.type:
        case "thinking" if block.thinking:
            print(f"[reasoning] {block.thinking}")
        case "tool_use":
            print(f"[calling] {block.name}")
        case "text":
            print(block.text)
```

| Block type | Printed value | Condition |
| --- | --- | --- |
| `thinking` | `block.thinking` | Only when the block contains text |
| `tool_use` | `block.name` | None |
| `text` | `block.text` | None |

A thinking block without text matches no case, so the console prints nothing for it.